An engineer at a quantitative research firm feeds very hard modeling problems to Claude Opus 4.8 and reasons that turning the model all the way up must give the best answers. She plans to do so for every request without comparing results.

The setting she has in mind is the `max` level of the effort parameter, which trades Claude's intelligence against token spend. On Claude Opus 4.8, `max` can deliver performance gains in some use cases, and intelligence-demanding tasks like hers are where it deserves a test.

The gains aren't guaranteed. The extra tokens might bring diminishing returns, and `max` can sometimes be prone to overthinking. A side-by-side trial on her real problems, for example `max` against `xhigh`, would show whether the added spend pays off. At either of those two levels she should set a large max output token budget, starting at 64k tokens.